`corporate_cidr` is the only address range that the security group of the internal Application Load Balancer (ALB) admits in the Claude apps gateway AWS Terraform module, and only on port 443. The module, at `examples/gateway/aws/terraform` in anthropics/claude-code, does not build the path from on-premises networks. Reaching the ALB from on-prem depends on existing routing into the VPC, by Direct Connect or VPN, which the operator or network team owns.